**Writing the routing condition for approved customers**

*Q:* Terse version: user profile retrieved from the Claude API. What exact value do I test before treating an end customer as approved by Anthropic for zero data retention (ZDR)?

*A:* Test that `programs.efs.features.data_retention_exemption.status` equals `active`. An approved end customer's profile contains this:

```json
{
  "programs": {
    "efs": {
      "features": {
        "data_retention_exemption": {
          "status": "active"
        }
      }
    }
  }
}
```

Only `active` counts as approval. For any other value, or when no status appears at all, that customer's requests stay in your workspace with 30-day retention rather than the workspace with ZDR. Get the profile by retrieving its ID, because the list call doesn't return the status, and send no beta whose name starts with `user-profiles-`.